**Q: If I approve Claude Tag replying on my behalf once, does it just keep doing that from then on? I don't want it acting as me unprompted.**

It does not carry on from a single approval. Claude Tag, which adds Claude to a channel in a team workspace like Slack, can access an individual's tools and respond on that person's behalf when it makes sense, but it asks for permission every time. This is separate from its work in the team's tools, where it operates from its own accounts and logs every change and who asked for it. Claude Tag is available for Team and Enterprise accounts.